**Fields that look blank because of beta selection**

Two fields on a customer's user profile can mislead a platform offering Enterprise Frontier Safeguards (EFS), depending on which betas the request used. An absent `programs` field may mean that the request carried a beta whose name starts with `user-profiles-`, and the remedy is to fetch the individual profile again with none of those. Empty `policy_attestations` may only mean that a beta was left off: add `platform-efs-attestation-2026-11-05`, or the response can't confirm that the customer is marked as eligible.